**"Turn them on" and "Not now"**

These are the two answers when Claude Code (v2.1.287 or later) asks whether to turn on the mods Claude writes in a session. A mod is a plugin whose functions run on events.

- **Turn them on** enables hot reloading. The mods load when the turn ends and reload after every turn that changes their code. The answer holds for the session, including after you resume it.
- **Not now** postpones loading only: the next time that session starts, the mods load without asking.